The ip-legal `cold-start-interview` skill in Anthropic's claude-for-legal repository describes the privilege available to a registered patent agent, someone registered to practice before the USPTO who is not a licensed attorney. According to the skill, client communications on matters "reasonably necessary and incident" to patent prosecution before the USPTO carry the federal patent agent-client privilege recognized in *In re Queen's University at Kingston*. The skill says this privilege does not reach work outside USPTO practice, such as trademark, copyright, open source software (OSS), trade secret, contracts or general advice.